Lucía, who keeps the books for a family bakery, came back from lunch and noticed that Claude was in charge of the browser again. She had logged in to a vendor account earlier, meant to log out, and never did.

She can still fix this. She was working in Claude's cloud browser, a browser on Anthropic's servers, in beta and rolling out gradually on Pro, Max, and Ultra plans. Control returns to Claude after a time limit or when the panel is closed, and Claude stays signed in to the site in that chat or task, able to act as her. Lucía selects "Take control" again and signs out of the vendor site and of any account she used to sign in, such as Google or Apple. If "Take control" isn't showing because the browser has stopped, she asks Claude to open the page again.